A no-findings audit counts as a complete, valid audit. An eval audit examines task design, harness design, metrics hygiene, grader design and whether the eval can detect the change being sought. When an eval for Claude models, prompts or configurations passes those checks, the auditor says that things are fine. No concerns are manufactured to fill out the report.